Students using a tutoring app built by Amara's small team hesitate to try a second way of solving a problem, because they fear overwriting the worked solution already in their chat. Some copy the whole thread into a notes file first.

Amara's backend uses the Claude Agent SDK for Python (`claude-agent-sdk` v0.1.51 or later), where two pieces solve this together. `fork_session()` copies a session into a new transcript, and the `resume` option of `ClaudeAgentOptions` continues that copy through `query()`. The student keeps working in the branch while the original session remains unchanged. Afterwards `list_sessions()` returns the original and the fork as separate rows, each with its own independent history:

```python
for s in list_sessions(directory=PROJECT_DIR):
    marker = "(fork)" if s.session_id == fork.session_id else "      "
    print(f"{marker} {s.session_id[:8]} {s.custom_title or s.summary[:50]}")
```

Both threads can appear in the app's sidebar, and the student can reopen either one.